Community managers who would rather put a question to their AI than navigate multiple dashboards are the stated audience of one plugin in the Claude marketplace on claude.com. The listing says the product was purpose-built for them. That product is the Gainsight Community MCP, which connects a Gainsight Customer Community to Claude and appears under the title Gainsight (Customer Communities).